**Decision guide: list or retrieve a Claude API user profile to read program standing?**

The `programs` object on a user profile (beta `BetaUserProfile`) holds two entries: `cyber` for the Cyber Verification Program and `efs` for Enterprise Frontier Safeguards. What they show depends on the kind of response.

**To learn whether a profile is active in the Cyber Verification Program, retrieve it.** `cyber` is `null` for a profile with no status in the program, but list and update responses are incomplete: they can show `null`, or a non-`active` status, for a profile that is `active` on retrieval.

**To learn which cyber tiers apply, retrieve it.** Tier reporting is all or nothing. Retrieval normally returns a key for every tier, applicable or not. The list of user profiles returns `tiers` as `{}`, which says nothing about whether the tiers are inactive.

**To learn anything about Enterprise Frontier Safeguards, retrieve it.** A list shows `efs` as `null` for every profile. Outside a list, `null` means that the platform's attestation for the program is not in place on the profile and the entity has not applied.

After retrieval, the same status words mean different things in each program:

| Value | `cyber.status` | `efs.status` |
|---|---|---|
| `pending` | With nothing `active`: an application or enrollment is under review, or what Anthropic approved does not yet apply to this profile | Anthropic's decision on the entity is awaited |
| `rejected` | With nothing `active`: the application or enrollment was declined | Anthropic declined the entity or removed it from the program |

An `efs.status` of `active` means that Anthropic approved the entity for the program. It does not mean that any single feature is approved; that answer is in `efs.features`, under the feature you need.